**Q: Enabling group mappings in Claude downgraded me from Owner, but I can still manage our identity provider. Can I repair this from the IdP side?**

You can. In your Identity Provider (IdP), assign yourself to a group that maps to an Admin or Owner role. The next step depends on the provisioning mode. With just-in-time (JIT) provisioning, log out and log back in to regain access. With SCIM, ask another Admin or Owner to click "Sync" in the Organization and access settings, or wait for the automatic sync cycle. This route works for both Claude and Claude Console organizations.